# Decision guide: will this Claude Code model setting work on my provider?

Two Claude Code settings behave differently depending on which provider serves the model. `advisorModel` picks the model that answers the server-side advisor tool, a deprecated feature that turns off starting in January 2027. `alwaysThinkingEnabled`, when set to `false`, asks Claude Code to turn extended thinking off in every session.

**You want an advisor and use Amazon Bedrock.** Leave `advisorModel` out. Bedrock is one of the providers where the advisor isn't available, and the key has no effect there.

**You want an advisor and use Claude Platform on AWS or Claude Models on Google Cloud (Anthropic managed).** Set the key, but only after confirming that you run Claude Code v2.1.300 or later, which these two platforms require for it.

**You want thinking off and use a third-party provider.** Don't count on `false` to stop it. Claude Code omits the `thinking` parameter from its requests instead of disabling thinking, and an adaptive-reasoning model may go on thinking.

**You want thinking off and use the Anthropic API.** Check the model first, because `false` does nothing on models that always think, such as Opus 5.5, Sonnet 5.5, Haiku 5.5 and the Fable models. Then consider your effort level, the setting for how deeply the model reasons. When thinking is off and Claude Code knows that the model rejects a level above `high` in that state, it sends `high` instead. Opus 5 is such a model, so disabling thinking there also caps the effort that Claude Code requests at `high`.